**An idle session can still have open runs**

Open and running are different states for a dynamic workflow run, the multi-thread job an agent launches in a Claude Managed Agents multiagent session (beta). Only a running run pins the session as busy, and it does so whether or not any of its threads has work in hand. If all open runs have gone idle, because the budget was hit (`budget_reached`) or you interrupted, the session is free to report `idle`. With a run still running, expect `session.status_idle` in a single case: nothing is working and a thread needs your client, reported as `requires_action`.